**Q: We want to match our PHP app's Claude API calls to entries in our logs using an `x-trace-id` value. Could someone post a complete example, imports included?**

Use a middleware, which the Anthropic PHP SDK runs around every HTTP request. This class adds the header with a random hex value and hands the modified request to `$next`, which continues the chain and sends it:

```php
use Anthropic\Middleware;
use Psr\Http\Message\RequestInterface;
use Psr\Http\Message\ResponseInterface;

final class TracingMiddleware implements Middleware
{
    public function handle(RequestInterface $request, \Closure $next): ResponseInterface
    {
        return $next($request->withHeader('x-trace-id', bin2hex(random_bytes(8))));
    }
}

$client = new Client(requestOptions: ['middleware' => [new TracingMiddleware()]]);
```

Registering it in the `Client` constructor's `requestOptions` covers every request from that client. The three imports are the SDK's `Middleware` interface plus the request and response interfaces.